"[Retiring] Intuit QuickBooks", a Claude connector that will stop working in January 2027, lists seven customer and invoice tools:

- `qbo_contact_create_customer`
- `qbo_contact_search_customer`
- `qbo_sales_create_invoice`
- `qbo_sales_update_invoice`
- `qbo_sales_delete_invoice`
- `qbo_sales_duplicate_invoice`
- `qbo_sales_get_invoices`

The two customer tools start with `qbo_contact_`, and the five invoice tools start with `qbo_sales_`.